**Q: I assumed that editing an organization plugin is a PATCH or PUT and only creating one is a POST. My request log from the Anthropic Go SDK shows POST for both. Is something wrong?**

A: Nothing is wrong, because anthropic-sdk-go uses POST for both operations and the path tells them apart. `client.Organization.Plugins.New` creates a plugin with POST /v1/organizations/plugins and takes an `anthropic.OrganizationPluginNewParams` body. `client.Organization.Plugins.Update` changes an existing plugin with POST /v1/organizations/plugins/{plugin_id}, so it needs the plugin ID string before its `anthropic.OrganizationPluginUpdateParams` body. Each method returns `*anthropic.Plugin` and an `error`.

```go
// newParams:    anthropic.OrganizationPluginNewParams
// updateParams: anthropic.OrganizationPluginUpdateParams
created, err := client.Organization.Plugins.New(ctx, newParams)

updated, err := client.Organization.Plugins.Update(ctx, pluginID, updateParams)
```